Helen leads financial planning and analysis, and her five analysts each work from a different copy of the account mapping. Sharing one Claude project, the place that holds reusable files and instructions, puts them on the same template, mapping, and threshold. This needs a Team or Enterprise plan, and the Project coordinator switch, if it appears, must be off. Helen gives Can edit to whoever owns those files and Can view to everyone else. The reason for the split is that editors can also change who has access. Before sharing, she goes through the file list, since everyone the project is shared with can open its files. Payroll detail stays out, along with anything else those people shouldn't see.